**Q: My business invoices in pounds, but I get a Stripe payout in euros. I figured Anthropic's Small Business plugin would quietly convert it to pounds so everything matches. Does it?**

It is told not to. Under the plugin's currency and locale rule, skills emit amounts in the business's stored `Currency`, the ISO code the business invoices in, which for you is GBP. A payment processor that settles in another currency is handled differently: the amount is shown in its own currency, with the settlement currency named. The rule uses your exact case as its example, a Stripe payout in EUR to a GBP business, and says such an amount is never silently converted. Expect that payout to appear labelled as EUR.